**Q: Big picture, what does it take to make an agent remember my users between visits? I keep hearing Claude Managed Agents can do it.**

It takes four steps, built on memory stores, which are persistent sets of files in the Claude Managed Agents public beta:

1. Create a memory store for the customer.
2. Attach it to each of their sessions through the `resources` list.
3. Let Claude read and write files under `/mnt/memory/` as it learns new preferences.
4. Inspect those files from your application through the Memory API.

To pick the right store when someone returns, your application can map its own user IDs to memory store IDs. In the Anthropic Python SDK, the calls involved are `client.beta.memory_stores.create`, `client.beta.sessions.create` and `client.beta.memory_stores.memories.list`. The API may change before general availability.